**Keep connected** is one of two buttons in the prompt that Claude Desktop (macOS 14 or later) shows after a connected folder is renamed or moved. Clicking it lets Claude read and modify files at the new location and run commands that access it. The choice covers only the session that tried to use the folder. Permission to delete files doesn't carry over. Any other session that uses the folder isn't changed, and it asks separately.